The legal-builder-hub cold-start interview in anthropics/claude-for-legal creates the shared company profile when `~/.claude/plugins/config/claude-for-legal/company-profile.md` does not exist. Claude is told to ask the company questions and write the answers to that shared file, following the template at `references/company-profile-template.md` in the plugin root, before continuing with the plugin-specific questions. It then tells the user: "I've saved your company profile — the other legal plugins will read it and skip these questions."